**Q: I edited the old release's config to disable workspace cleanup before rolling back self-hosted Claude Managed Agents. The new release is going away, so I can skip its files, correct?**

No, edit those too. Idle cleanup, which deletes the `/workspace` files of sessions that have been idle for a set time, has to stay off no matter which release ends up starting, so the change belongs in the old release's files and in the new release's files. Do this on every rollback, including one that you plan as a plain redeploy. A redeploy can still finish as a restore from your database backup, and after any restore, idle cleanup can delete files that you still need.